**Q: My manager thinks the jump from 0.x to 1.x of the `anthropic` Python SDK is pure busywork that a rename script can handle. True for everything?**

For almost everything, with a single exception. Nearly all the required edits in this upgrade are mechanical, but code that still calls `client.completions.create()` (Text Completions) has to be ported to `client.messages.create()`. That is a breaking change, because the old method no longer exists in 1.x, and it is the one step that is not mechanical.

Each call needs someone to read it. The prompt string gets split into `messages` and possibly `system=`, `max_tokens_to_sample=` turns into `max_tokens=`, and the output is read from the text blocks of `message.content` instead of `completion.completion`.